**Q: We ship an Android app on the Zoom Video SDK, and a separate team owns the server code that handles tokens. My understanding is that the two sides should stay on the same SDK release family. Correct?**

Yes, that matches the advice in the partner-built Zoom plugin for Claude, found in the anthropics/knowledge-work-plugins repository on GitHub. The compatibility notes of its Android Video SDK versioning reference say: "Keep app and backend token logic aligned with the same Video SDK release family." For your setup, this means treating the Android client and the backend token code as a pair when you plan versions. When the app moves to a different Zoom Video SDK release family, the token team's logic should be aligned with that family too.